Gareth manages laptops for a game studio. All of them are enrolled in MDM, and a script copies the Claude Desktop on third-party (3P) configuration file onto each one. He listed no hosts and assumed that Claude's shell commands were cut off from the internet. A test download in a Code session succeeded.

On a device whose only configuration is the local configuration file, including one copied there by a script, an unset egress allowlist, `allowedEgressHosts`, doesn't turn on Claude Code's sandbox by itself. Unless `blockReadsOutsideWorkingDirectories` is `true`, Claude Desktop doesn't limit the hosts that shell commands in Code sessions reach.

MDM enrollment doesn't change that. What counts is a managed source for Claude Desktop itself, such as an MDM profile that carries its configuration. Delivered that way, an unset key turns the sandbox on, and where it runs, shell commands reach no host.